A skill's `allowed-tools` became tied to its hooks under one kind of policy in Claude Code 2.1.304 (October 19, 2026). The policy in question allows hooks from plugins only. Under it, a skill that is used in the main conversation and whose hooks are kept out no longer gets its `allowed-tools`. The change was stated for that policy and for use in the main conversation.